**Q: Nobody recorded which version of the MCP tunnel we deployed for Claude Enterprise. The manifests list a proxy image called `mcp-proxy` and no client image at all. Can that narrow it down?**

It can. That combination matches Helm chart 2, the earlier version from the MCP tunnels research preview: its proxy image is `mcp-proxy`, and it ships without a tunnel client image. Confirm on the tunnel's page in **Organization settings > Tunnels** in claude.ai. The banner "This is a beta tunnel" marks Helm chart 2 or earlier, or the research preview's Docker Compose file. Such a tunnel keeps working, but you can't upgrade it in place and have to replace it. Never change the old install's chart, because with Argo CD or `helm template` nothing stops chart 3 from replacing it.